**Top-level token totals can reflect only the answering model**

412 input tokens and 264 output tokens are the top-level `usage` figures in one sample Claude Messages API response where a fallback model replaced `claude-opus-5-5`. They match the `fallback_message` entry alone. The declined attempt, typed `message`, is listed separately with 535 input tokens and 0 output tokens. To see every attempt under server-side fallback (beta), with its `model`, `input_tokens`, `output_tokens`, `cache_read_input_tokens` and `cache_creation_input_tokens`, read the `usage.iterations` array.